**Using corporate-legal with no connectors set up**

File access alone is enough to run the core features, and anything that depends on an absent connector switches to a manual alternative and does not fail silently. Users who do want integrations can link a virtual data room such as Intralinks, Datasite or Box, a board portal such as Diligent or BoardEffect, document storage, or Slack. These optional connections belong to the corporate-legal plugin in Anthropic's anthropics/claude-for-legal repository, whose setup interview tells users, "You don't need all of these."